Claude's answers in Newfront's benefits-question test differed from those of other AI models, according to Anthropic's case study on the insurance platform Newfront. The other models gave generic responses, while Claude incorporated specific details from individual client plans. The case study, which does not identify the Claude model version, also says that Claude understood complex insurance terminology and gave employees clear, accessible explanations.